**Hi, first time building a Claude skill here! I ran `scripts/package_skill.py` from the skill-creator guide, got a list of errors, and now I can't find a zip anywhere. Did it end up somewhere odd?**

No zip file was written. The skill-creator guide in Anthropic's plugin-dev plugin (repository `anthropics/claude-plugins-official`) explains that the script validates a skill before packaging it, and when validation fails, it reports the errors and exits without creating a package. The guide's remedy is to fix the validation errors and then run the packaging command again:

```bash
scripts/package_skill.py <path/to/skill-folder>
```